**How locked in are we once we connect our own bucket to Enterprise Frontier Safeguards?**

Customer-owned storage is partly reversible. For Enterprise Frontier Safeguards (EFS, in beta) on Claude Platform, you can change your bucket, and you can stop using it. Stopping has a consequence: the workspace comes off EFS.

One side effect may outlast the bucket. Using customer-owned storage can permanently turn on Access Transparency, which records Anthropic personnel access to the data it covers. When you provision the bucket, plan for it to serve one Anthropic organization only. If your company has several organizations, don't design around a single bucket shared among them.